Deciding whether a base agreement or an amendment prevails in a conflict is a matter of legal interpretation, and an amendment's wording can also be ambiguous. Both situations are passed to Legal and left unresolved in the report: conflicts are flagged and routed, while ambiguous language is quoted exactly, with the ambiguity marked and no meaning inferred. These two limits are stated for amendment-history, the contract-tracing skill in Anthropic's claude-for-legal commercial-legal plugin.